`…and N more` is the truncation line in Claude Code's `Error: Invalid --agents configuration:` output. It appears when the invalid `--agents` value, which holds CLI-defined subagent definitions, generates more than 20 problem lines. Claude Code prints the first 20 problems and replaces the rest with this line. Fix the problems that are listed and run the `claude` command again.